**Q: I'm a little wary of next-steps. If I hit `1` by accident, it'll fire that suggested prompt off immediately, won't it?**

No. The next-steps plugin in the anthropics/claude-plugins-community repository never submits a prompt on its own. Pressing `1`, `2` or `3` from an empty prompt box, or clicking a suggestion, only fills the box with that prompt as a draft. Nothing is sent until you press Enter yourself, and you can edit the text before doing so. An accidental keypress on a suggestion such as "run the tests you just wrote" leaves that sentence sitting in the box, unsent.